`client.files().download(...)` can be called in two ways in the Anthropic Java SDK: with a file ID string such as `"file_abc123"`, or with a params object. Either form returns a binary response of type `com.anthropic.core.http.HttpResponse`. The SDK uses that type for Claude API responses that aren't necessarily parsed as JSON, and its `body()` method gives access to the content.

```java
import com.anthropic.core.http.HttpResponse;

HttpResponse byId = client.files().download("file_abc123");
HttpResponse byParams = client.files().download(params);
```